During code review, Kenji notices that a teammate's Model Context Protocol (MCP) client reads the payload of every reply as though the call had worked. When a server reports a failure, the code looks for data that is not there and crashes.

The fix is to model replies the way the MCP 2026-07-28 schema does. A `JSONRPCResponse` is a response to a request, and it contains either the result or an error. It is a union of two types:

```ts
type JSONRPCResponse =
  | JSONRPCResultResponse
  | JSONRPCErrorResponse;
```

`JSONRPCResultResponse` is the successful case and has a `result` field. `JSONRPCErrorResponse` indicates that an error occurred and has an `error` field. Kenji asks his teammate to type incoming replies as `JSONRPCResponse` and to write one branch for each member of the union.